An engineer has spent a long session with an agent mapping out a slow database layer. He now wants to try two fixes, a cache and a query rewrite, each beginning with everything the agent has learned so far. Until now he has replayed the whole conversation by hand for the second attempt.

Session forking in the Claude Agent SDK for TypeScript fits this need. Version 0.1.0 added the `forkSession` option, which is used when resuming a session: the conversation branches, so different approaches can be explored from the same starting point. He resumes the investigation with `forkSession` once for the cache idea and again for the rewrite.

The option shares its name with a later addition. Version 0.2.76 added a function, `forkSession(sessionId, opts?)`, for branching conversations from a point.